**Q: I submitted my Claude plugin to our org library as "Required," so everyone has to get it once it's approved, right?**

Not necessarily. When a Team or Enterprise organization requires review, an owner, or someone with permission to review requests, checks the plugin before it's published. The option you picked among Available to install, Installed by default and Required is only a proposal. The reviewer sees your choice preselected and is free to change it.

The audience isn't your decision either: the reviewer chooses whether the plugin goes to everyone or to specific groups. If you have reasons for wanting it required, you can put them in the optional release notes that go to the reviewer when you submit.